**Decision guide: event tickets or VOD registrations in the Zoom Events API**

The Zoom Events API keeps tickets for events separate from registrations for Video On-Demand (VOD) channels. The choices below use the endpoint inventory in the Zoom plugin, a partner-built Claude plugin in Anthropic's knowledge-work-plugins repository. All paths follow `https://api.zoom.us/v2`.

**Is the task about an event's tickets as a group?** Use `/zoom_events/events/{eventId}/tickets`. To see the tickets, send GET (`getTickets`). To create tickets, send POST (`createTickets`).

**Is the task about one known ticket?** Add its ID: `/zoom_events/events/{eventId}/tickets/{ticketId}`. Choose GET to fetch it (`getTicketDetails`), PATCH to update it (`Updateticket`) or DELETE to remove it (`deleteTicket`).

**Is the task about registrations for a VOD channel?** Leave the event paths and use the hub path `/zoom_events/hubs/{hubId}/vod_channels/{channelId}/registrations`. GET lists the registrations (`ListVODRegistration`), and POST makes a VOD channel registration (`VODTicketRegistration`). That last operation ID contains the word "Ticket", but it is listed under the Video On-Demand Registrations tag, not under Tickets, and its path needs a hub ID and a channel ID instead of an event ID.

**Is the task about the channel's registration questions?** Use the neighbouring path `/zoom_events/hubs/{hubId}/vod_channels/{channelId}/registration_questions`. GET reads the questions (`getRegistrationQuestionsForVODChannel`), and PUT updates them (`updateRegistrationQuestionsForVODchannel`).

The update method differs between the two areas. A single ticket is updated with PATCH, whereas a VOD channel's registration questions are updated with PUT.